**Q: Could someone paste a full Python example of Claude's tool runner streaming? I keep finding fragments.**

Here is the whole pattern with the Python SDK and `claude-opus-5-6`. The tool runner, which runs your tools and manages the conversation, is in beta and lives under `client.beta.messages`. `calculate_sum` stands for a tool you defined with the `@beta_tool` decorator.

```python
client = anthropic.Anthropic()

runner = client.beta.messages.tool_runner(
    model="claude-opus-5-6",
    max_tokens=1024,
    tools=[calculate_sum],
    messages=[{"role": "user", "content": "What is 15 + 27?"}],
    stream=True,
)

for message_stream in runner:
    for event in message_stream:
        print("event:", event)
    print("message:", message_stream.get_final_message())

print(runner.until_done())
```

Watch the indentation. `message_stream.get_final_message()` comes after the inner event loop and returns that turn's accumulated message, so it runs once per turn. `runner.until_done()` comes after the outer loop.